An operator who wants a sign that a Claude apps gateway might be exposed to the public internet can find it in the audit stream. While `access_control.allow_cidrs` has no entries, each gateway process records the client IP of the first request it receives from a public address. The request itself is handled normally. The audit event holding that address is named `access.public_client`.